The last cacheable block of a Messages API request can be cached without the developer choosing where a breakpoint goes. From February 19, 2026, on the Claude API and Microsoft Foundry, adding one `cache_control` field to the request body was enough. As more turns were added to a conversation, the system advanced the cache point. Anthropic named this feature automatic caching.